**Q: Where do I click to give a group one shared monthly budget in Claude Enterprise?**

You set a pooled group budget (in beta for Enterprise plan organizations) together with the member monthly limit:

1. Go to Organization settings > Usage.
2. Scroll to Spend limits and open the "By group/tier" tab.
3. Click the menu button to the right of the group and select "Edit limits."
4. Under Pooled monthly budget, select "Set amount." A suggestion based on the group's recent usage is filled in, and you can change it.
5. Under Member monthly limit, click "Use" to apply the suggested limit, or enter your own.
6. Click "Save."

If the member monthly limit is too low for the pooled budget, a warning appears with an option to raise it.